**No redirect: the linking outcome that carries no error code**

"No redirect" is the case in linked billing, a beta part of Claude Platform OAuth, where your redirect URI never receives a callback and the person simply reappears in your product. Three events produce it: the person closed the approval page, the `request_uri` had expired, or the `request_uri` had been used before. Your app receives nothing that distinguishes them, and no connection is made in any of them. The remedy is the same for all three: create a new pushed authorization request and send the person to approve again.